Priya, a participant in Anthropic's Agent SDK workshop (the `anthropics/agent-sdk-workshop` repository), wants to build an agent around her own idea, a helper for a community garden. She opens the folder where she expects sample records, finds nothing to load, and wonders whether her clone of the repository is broken.

Her clone is fine. In the workshop's freeform breakout, the data directory `02-breakouts/freeform/data` is intentionally empty. Participants fill it themselves by dropping in JSON files that feed the tool categories they enable. A tool category is a named group of tools, such as `knowledge` or `schedule`, with its own expected data.

For her garden helper, Priya enables `knowledge` and `schedule`. She then adds `knowledge_base.json` with her planting guides and `calendar.json` with the volunteer days, both placed in `02-breakouts/freeform/data`.